Duplicating a phone role is what a POST request to the roles collection does in the Zoom Phone API. The same path lists roles when called with GET. Reading, updating or deleting one role requires its `roleId` in the path. The endpoint inventory in the Zoom plugin of Anthropic's knowledge-work-plugins repository assigns the five calls these operation IDs.

```
POST   /phone/roles            DuplicatePhoneRole
GET    /phone/roles            ListPhoneRoles
GET    /phone/roles/{roleId}   getRoleInformation
PATCH  /phone/roles/{roleId}   UpdatePhoneRole
DELETE /phone/roles/{roleId}   DeletePhoneRole
```